According to the gotchas file of grant-rfp-writer, a skill in Anthropic's small-business plugin, inventing past performance or outcomes in a proposal is "a legal exposure, not a writing choice." The file gives its reasoning: a federal application includes a certification page stating that the submission is true and complete, and false statements carry consequences under the False Claims Act. It adds that a single sentence is enough to create this exposure.